# Which profile serves session titles, tasks, and the connection test

Three things do not move to the SSH host's credentials when Claude Desktop runs an SSH remote session on Amazon Bedrock: session titles, tasks, and the connection test. Although the Claude Code engine on a Linux or macOS host authenticates through the host's AWS profile (in Claude Desktop 7.37095.0 or later), these three go through a different one, the AWS profile on the user's device.